The Product Arn is an identifier that AWS Marketplace presents during a subscription to a Voyage AI embedding model. It appears once the user has selected "Continue to configuration" and chosen a region. As the Claude Cookbooks embeddings guide explains, this value is the model package ARN, and it is required for creating a deployable model using Boto3. The ARN to copy is the one that corresponds to the region the user selected.